**Changes that don't show up as parameter errors: does migration catch them?**

*New to this. I get that invalid parameters need fixing, but what about subtler differences? We have subagent prompts, and users can see Claude's reasoning. Target is Claude Opus 4.7.*

Both of your cases are handled by `/claude-api migrate`, the `claude-api` skill's migration subcommand. It flags prompts that might behave differently on the target model in four categories: length control, tool triggering, subagents and instruction following.

For the visible reasoning, it deals with a silent default on Claude Opus 4.8 and Claude Opus 4.7. When reasoning is surfaced to users, the skill opts back into thinking summarization by setting:

```text
thinking.display: "summarized"
```